**Is the Claude Console the place to register my workers' environment?**

*Our organization signs in to the Claude Console, so I assumed the environment for our custom workers gets made there, even though we self-host Claude Managed Agents.*

It doesn't. For your own workers on a self-hosted server, both the environment and its environment key come from the admin CLI, `cma-server-admin`. The tool sits at the top of the release archive, so change to that directory and run:

```bash
echo "$ANTHROPIC_API_KEY" | ./cma-server-admin bootstrap \
  -base-url http://127.0.0.1:8400 -name my-env -key-file -
```

`ANTHROPIC_API_KEY` holds your server API key here. The `-base-url` value shown suits workers on the machine that runs the quickstart stack. The output includes the new environment's ID and its key, which appears only once.